**Writing up our security ownership list for self-hosted Claude Managed Agents. Which items that used to sit in Anthropic's column land on us?**

All of them. Self-hosted Claude Managed Agents, where you run both the service and the sandboxes, follows the security model written for self-hosted sandboxes, but every duty that model gives to Anthropic becomes yours. That includes securing the server, hosting memory stores, and detecting unusual usage.

One recommendation changes too. For self-hosted sandboxes, the suggested practice is a separate workspace and environment for each trust boundary. When you host the service as well, each trust level needs its own deployment instead, meaning its own server or servers, database, and sandboxes.